**Workspace, analytics and error additions in Anthropic Go SDK 2.19.0**

Version 2.19.0 of the Anthropic Go SDK (anthropic-sdk-go), dated 2026-12-07, added `user_profile_ids` as a filter for listing workspaces. Organization skills analytics gained `plugin_id`. Workspaces gained the `storage_capacity_reached` error code. The eligibility list methods, which the same release added to beta user profiles, received typed errors.